An engineering director at a logistics software firm is asked by the finance lead whether the money spent on the team's AI coding assistant is paying off. She has invoices and a general feeling that work moves faster, but no method for joining the two. The Claude Code ROI Measurement Guide addresses this question. It lives in the GitHub repository anthropics/claude-code-monitoring-guide and walks through four steps for Claude Code usage in a development organization: setting up telemetry (the collection of usage data), measuring costs, tracking productivity, and calculating return on investment, or ROI. Because the walkthrough treats cost and productivity together, the director can collect the data first and then work out the return from it. Her starting file in the repository is `claude_code_roi_full.md`, the complete implementation guide.